**Q: Big board, small question. How do I get Claude to look at just one corner of a whiteboard?**

Drag across that region of the board. In Claude Whiteboards, the beta shared board for working through ideas with Claude, dragging across an area lets you ask Claude about just that part.

Suppose a launch-planning board has one cluster for marketing and another for engineering, and your question concerns only marketing. Drag across the marketing cluster and then ask your question, so that it applies to that region and not to the whole board.